**Q: I've run support on traditional ticketing tools for years. How does Richpanel say it differs from a ticketing system that added AI features?**

Richpanel positions itself as a new way to run support. In its Claude marketplace listing, it describes the product as a team of AI agents plus the helpdesk they work in, offered in place of "a legacy ticketing system with AI bolted on." In that model the AI agents resolve conversations end to end, and human staff take the exceptions in the same inbox. Richpanel also calls itself one of the fastest-growing choices for AI customer support. Both statements are the company's own positioning.